**Total beginner here. When people say Claude was "trained," what does that mean? Did it just read a mountain of text?**

Text is part of it, but not the whole picture. Large language models such as Claude are trained on a variety of content, including text, images and multimedia. The purpose of this training is for the model to learn the patterns and connections between words and content. Anthropic describes training this way in its privacy guidance for consumer products such as Claude Free, Pro and Max, where it explains why material gathered for training, for example from public websites, can incidentally contain some personal data.